`mcpMessages()` is a beta helper in the Anthropic TypeScript SDK that converts the messages of a Model Context Protocol (MCP) prompt into Claude API messages. Its output goes into the `messages` field of `anthropic.beta.messages.create()`. In the example, `mcpClient` is a connected MCP client and `anthropic` is an `Anthropic` client:

```typescript
import { mcpMessages } from "@anthropic-ai/sdk/helpers/beta/mcp";

const { messages } = await mcpClient.getPrompt({ name: "my-prompt" });
const response = await anthropic.beta.messages.create({
  model: "claude-opus-5-6",
  max_tokens: 1024,
  messages: mcpMessages(messages)
});
```